# Decision guide: what to ask Claude Tag for around a call

Claude Tag can work from call transcripts that a recorder posts in a project channel. The right request depends on what you need.

**You want every call written up and its action items tracked.** Connect the tracker to the project channel that receives the recorder's transcripts. Then assign the work to Claude Tag as a standing responsibility, meaning one instruction in the channel that applies to each later transcript.

**The call settled a single question.** Meeting notes may be the wrong format. Claude writes whichever document you name from the same thread, so ask for a decision doc in place of notes. For example: "@Claude, write this up as a decision doc instead."

**A task surfaced in the discussion after the call.** When someone in the thread raises new work and says who owns it, ask Claude to file a ticket for it. The ticket link comes back in the thread.

**You want Claude to speak only when a person asks.** Turn off Respond automatically, the channel's proactive replies setting. Claude then replies only to a tag from a person. The cost is that the recorder's transcript posts are ignored, and they stay ignored until somebody in the channel turns the setting back on.

| Need | Action |
|---|---|
| Notes and tickets for each call | Connect the tracker, assign a standing responsibility |
| Record of one settled question | Ask for a decision doc in the thread |
| One extra task with an owner | Ask Claude to file it |
| Replies only when a person tags Claude | Turn Respond automatically off |